# Worked example: removing `grep` and adding a tool to a self-hosted worker

Suppose you run managed-agent sessions with the worker in the Anthropic TypeScript SDK and want a different set of tools from the default. The starting point is the runner in the claude-quickstarts Vercel self-hosted sandbox demo, `runner/runner.mjs`, which calls `EnvironmentWorker.handleItem()` with six tools: `bash`, `read`, `write`, `edit`, `glob` and `grep`. All six operate on the real filesystem of the sandbox.

The goal here is to drop `grep` and add one custom tool, called `myZodTool` below.

```ts
import { betaZodTool } from "@anthropic-ai/sdk/helpers/beta/zod";
import { betaAgentToolset20260401 } from "@anthropic-ai/sdk/tools/agent-toolset/node";

client.beta.environments.work.worker({
  // ...
  tools: (ctx) => [...betaAgentToolset20260401(ctx).filter((t) => t.name !== "grep"), myZodTool],
});
```

Reading the `tools` line from left to right:

1. `tools` is a factory function, not a fixed array. The worker calls it once per claimed session and passes `ctx`, the tool context of that session.
2. `betaAgentToolset20260401(ctx)` returns the default tools.
3. The `filter` call keeps every tool whose `name` is not `"grep"`, leaving five.
4. `myZodTool`, which you define yourself, is appended, for six tools in total.

The option accepts the same tool type that `client.beta.messages.toolRunner` does.

The `// ...` comment stands for the remaining worker options, and a method call then starts the worker. For a poller process of your own, pass `environmentId`, `environmentKey`, `workdir` and `signal`, construct the client with `new Anthropic({ authToken: environmentKey })`, abort the signal's `AbortController` on SIGTERM, and call the long-lived `.run()`. For a single work item that another process has claimed, call `.handleItem()`, which reads the `ANTHROPIC_*` env vars.